**Which MCP server mistakes does the Claude Code plugin validator treat as outright errors?**

On Claude Code v2.1.281 or later, `claude plugin validate` checks the MCP server entries a plugin declares, and its errors include these:

- An entry that Claude Code would drop when it loads the plugin.
- A `${user_config.KEY}` reference to an option the manifest doesn't declare. If an entry uses `${user_config.api_token}`, for instance, `plugin.json` needs an `api_token` option under `userConfig`, the key listing values Claude Code prompts the user for.
- A remote `url` that isn't a valid absolute URL.

These apply to entries in `.mcp.json`, in a `.json` file that `mcpServers` names, and inline in `plugin.json`.